The `related_matters` field in `_log.yaml` is how the litigation-legal plugin, in Anthropic's anthropics/claude-for-legal repository, links a piece of incoming legal correspondence to a matter that already exists. The item's file is not moved; it stays in `inbound/`. An item that is handled and closed without needing a matter also remains in `inbound/`, where it serves as a record.